A pull request should not be able to rewrite the rules used to judge it, and the claude-quickstarts review agents prevent that by taking their settings from the base branch. Two further points shape a run: pytest is the only test runner supported, and there are six setups to choose from through `--setup`, with `cheap` and `thorough` among them. All of this applies to the pull request review crew in the repository's `pr-review-crew/` folder.